**Q: Two users sent me similar SSH cards from Claude Desktop: "Ask your admin to change sshTransport from builtin to system-openssh" and "Ask your admin to correct the sshTransport setting." Same fix?**

No. In both cases Claude Desktop connected with its built-in SSH client to a host that needs the device's OpenSSH client, but the reasons differ.

The first card appears because your configuration sets `sshTransport`, the setting that selects the SSH client, to `builtin`. Change it to `system-openssh`, as the title says.

The second appears because the app can't read the value of `sshTransport`, for example because of a misspelling. Review the value that the device receives and correct it.